Sibling organizations under one parent never write to a common Access Transparency transparency log. In this beta Compliance API feature, Anthropic maintains one append-only, signed event log for each organization, children included. Anthropic's verifier, `axt-verify`, reflects the separation: a state file that belongs to a different log is a configuration error and produces exit status `2`. The fixed string that differs from child to child, built from `axt.anthropic.com/` and that child's organization UUID, is the log's origin.